In the Claude API, the term compaction means swapping the older turns of a conversation for a summary. Claude writes that summary on the server, which leaves the developer with no summarization code to build. The feature is in beta and comes in two kinds, compaction on demand and compaction at a token threshold. Both work by having Claude produce the summary server-side.